**I'm about to start my first app, and I assumed the Respiro founder, who had no coding background, would call building the product the hardest part. Is that what he said?**

No, he said the opposite. Kostiantyn Vlasenko, creator of the stress management iOS app Respiro, was asked what he would have done differently in the Claude Code Day Zero Questionnaire, the set of questions in Anthropic's founder profile of May 1, 2026. He answered: "I wish I had realized earlier that building a product is actually the easy part. Communicating its value is much harder!" In his view, it is surprisingly easy today to build something high-quality, especially with tools like Claude. He called the real challenge getting people to understand why the product matters and why they should care.